**Rollout memo: bringing a second Enterprise Grid into Claude Tag**

To: Workplace IT
Subject: What to expect with read-only mode left on

We will connect the acquired company's Slack Enterprise Grid next week. Claude Tag read-only mode, which makes claude.ai and Slack refuse some manual changes, stays on. We use it with the Claude Tag API, a beta limited to Claude Enterprise organizations.

**Connecting.** An organization owner makes the new connection. The mode permits that for a workspace or a Grid, so book an owner's time.

**Individual workspaces.** Please don't try to add the Grid's workspaces by hand, because that is refused. A Grid workspace is set up automatically the first time someone uses Claude in it, which the mode allows.

**Channels.** New entries will show up in the API's list of channels without an administrator's involvement. Three allowed actions can cause this: first use of Claude in a channel, saving an allowed setting on it, and adding Claude to it in Slack where Claude isn't off.

**Shared channels.** Their teams use Slack Connect channels, which are shared with other organizations. Adding Claude to one can set it up even if Claude is off there, in the case where Claude can't confirm that the person who added it is a full member of our organization. Such a channel stores the guest policy `restrict`.

**Bundles.** A Bundle gives Claude access through its contents, such as repositories and credentials. Our standard Bundles are neither the on-call Bundle nor a channel's own Bundle, so attaching or detaching them by hand on a new workspace, channel, or group direct message is refused. Deleting one while it is attached to any of those is refused too. Attaching or detaching them elsewhere, such as on the Slack defaults (Claude Tag's **Slack** page in claude.ai), is allowed.